**Q: So I got regular video working in my Zoom Video SDK Windows app by grabbing the canvas off the user object. I did the same thing for screen share with `user->GetShareCanvas()` and my window stays empty. What am I missing?**

You are taking the canvas from the wrong object. The Zoom plugin's Windows Video SDK screen share guide (anthropics/knowledge-work-plugins) lists `user->GetShareCanvas()` as the cause of a share not being visible. Its key takeaway is to always get the share canvas from the `IZoomVideoSDKShareAction*` passed to the `onUserShareStatusChanged` callback, and never from the user object. A user can have several active shares at once, and the share action represents one specific stream.

```cpp
// CORRECT
void onUserShareStatusChanged(..., IZoomVideoSDKShareAction* pShareAction) {
    pShareAction->getShareCanvas()->subscribeWithView(...);
}

// WRONG
user->GetShareCanvas()->subscribeWithView(...);
```